**Q: Our deploy pipeline attaches the same Bundle every time it runs. Do I need an "already attached?" check before calling the Claude Tag API?**

No check is needed. Attaching a Bundle a second time responds with `200` and the Bundle target that already exists. A Bundle target is the record of that attachment, and its ID starts with `btgt_`.

The rule is broader than attachments. In the Claude Tag API (beta, Claude Enterprise organizations only), repeating a change leaves the resource in the state that the first request produced. The single exception is creating a Bundle, where a repeat makes a second one. Safe to repeat doesn't always mean `200`, though: a repeated `DELETE` gets `404`, and a re-added credential or domain entry gets `409`.